**Q: Redeployed the Claude apps gateway with a policy edit. Claude Desktop hasn't changed. How long does it take?**

Most settings apply only when Claude Desktop next starts. The app fetches its configuration, the bootstrap response, from the gateway at startup, so a copy that was closed during your redeploy picks up the change the next time it opens.

A copy that is already open checks for a changed response every 10 minutes by default, but it applies only a few settings without a restart. For the rest, the user sees a **Relaunch Claude Desktop** card in the sidebar and stays on the previous configuration until the app restarts.